Anyone checking whether the Model Context Protocol (MCP) Governance Working Group has altered its goals or rules can look in one place, because every amendment and every revision of the success criteria is entered in the Changelog of the group's charter. Changes are anticipated: the targets were kept conservative on purpose, and the text is meant to evolve while the group takes shape. The charter identifies itself as v0.1.